Marta runs a small ceramics studio and has spent an afternoon working out a kiln firing schedule with Claude, inside a project she keeps for her own use. Her studio partner wants to see the conversation, and she would rather send it than retype it.

The Claude changelog has an entry for this, dated November 13, 2026 and titled "Share project threads by link." It announced that a thread from a personal project can now be shared by link. The feature is in beta, and it is available on Pro and Max plans. If Marta is on one of those plans, she can share the thread by link and pass that link to her partner, who can read it once signed in.